A home automation hub written in Go ships with an executable, `mcp-server`, that offers light and thermostat controls as MCP tools. The developer wants Claude to operate them through the beta tool runner in the Claude API's Go SDK, which runs the tool use loop automatically, but doesn't yet have a connection to that program.

The connection comes from the MCP Go SDK, imported under the alias `mcpsdk`. A client is created with a name and version, and `Connect` opens a session over a command transport:

```go
import mcpsdk "github.com/modelcontextprotocol/go-sdk/mcp"

mcpClient := mcpsdk.NewClient(&mcpsdk.Implementation{Name: "my-app", Version: "1.0.0"}, nil)
session, err := mcpClient.Connect(ctx, &mcpsdk.CommandTransport{Command: exec.Command("mcp-server")}, nil)
if err != nil { log.Fatal(err) }
defer session.Close()
```

The resulting `session` is used to list the server's tools and convert them into runner tools. It stays open until the runner is done.